**Q: If I point our Claude Code self-hosted runners at Amazon Bedrock, that cuts Anthropic out of the loop entirely, right?**

No, only the model requests move. You can configure the runner, the process you deploy to execute cloud sessions, for Amazon Bedrock or Google Cloud's Agent Platform (formerly Vertex AI). Sessions it starts then call the model in your AWS or Google Cloud account, with your credentials.

The rest of the traffic stays. The runner still polls Anthropic for sessions, and each session still sends its event stream, which carries prompts, responses, and tool results, to `api.anthropic.com`. The plan requirement and the Zero Data Retention exclusion for self-hosted environments continue to apply as well. Self-hosted environments are in public beta on Team and Enterprise plans.